`ant auth login` with `--profile admin --admin` does two things on Claude Platform. First, `--admin` adds `org:admin` to the scopes a sign-in already requests, so the session can change things across the organization instead of in one workspace. Second, `admin` becomes the CLI's active profile, and your other shells pick it up too.

```bash
ant profile list
ant auth login --profile admin --admin
```

Clients in those shells that rely on the active profile, the `ant` CLI among them, can run as an admin until you switch back. Record the asterisk-marked profile beforehand and restore it at cleanup.